Paperwork last, infrastructure first: that is how the lead developer of a Claude-based grant-writing tool usually works. He intends to spin up an organization for employees today and let the agreements be accepted next week, expecting the retention setting of the customer-facing organization to carry over either way.

The sequence matters here. His customer-traffic organization has Legacy zero data retention (Legacy ZDR) for the whole organization, and he wants an internal organization, meaning a separate one for staff use of Claude, covered by Enterprise Frontier Safeguards (EFS, in beta) on Claude Platform. Legacy ZDR is copied to a new internal organization only when the EFS terms are accepted before that organization is created. One created ahead of the acceptance doesn't receive the copy.

He should accept the EFS terms first and create the organization second, keeping in mind that the resulting link between the two organizations can't be undone.